**When an error result becomes an exception (TypeScript Agent SDK)**

Whether a failed response raises an exception in a TypeScript Claude Agent SDK streaming-input session depends on its position in the conversation. If the prompt generator has more user messages to send, an error result such as `error_during_execution` arrives with no throw. If the failed response is the last one, your code receives the error result and then an exception follows. Handling that case takes a `try`/`catch` around the `for await` loop over `query()`, where `messages()` is the prompt generator:

```typescript
try {
  for await (const message of query({ prompt: messages() })) {
    console.log(message.type);
  }
} catch (error) {
  console.error("Last response ended in an error result", error);
}
```